Librarians testing a reference assistant report that it answers opening-hours questions instantly, yet on long research requests it sometimes never searches the catalogue or quits before verifying a citation. The assistant runs Claude Haiku 5.5 with `output_config.effort`, the setting for how much the model thinks, fixed at `low`.

That pattern matches the level. On Claude Haiku 5.5, `low` is the cheapest and fastest choice and suits chat, short tool tasks and simple high-volume requests. In long agent prompts it makes the model likelier to skip a search, stop early or skip a check.

The developer can keep `low` for the quick questions and send `high` for research, since `high` is meant for knowledge work, longer agent tasks and strict instruction following. `xhigh` and `max` are worth using only where evals show better quality, and at those levels performance, cost and speed should be compared with Claude Sonnet 5.6.